Gabbiere, the plugin from GLP Labs, appears in the Claude marketplace under the category "Claude history". Its developer tier is shown as Verified. In the marketplace's own definition, "Verified plugins come from developers whose identity Anthropic has verified", so the label on Gabbiere refers to Anthropic having checked who its developer is.